`initial_events.user_message.content.image.source.base64` is the inline form of an image source in the Anthropic Terraform provider's `anthropic_beta_deployment` resource. It takes two optional strings. `data` holds the Base64-encoded image data, and `media_type` gives the MIME type of the image, with "image/png", "image/jpeg", "image/gif" and "image/webp" as examples of such types.

```terraform
image = {
  source = {
    base64 = {
      data       = "<base64-encoded image data>"
      media_type = "image/png"
    }
  }
}
```